# Self-test: true or false on raw schemas in the Claude SDKs

Structured outputs make Claude's response follow a JSON schema sent in `output_config.format`. A raw schema is one supplied as plain JSON instead of being derived from a language type. Judge each statement before reading its answer.

**1. In the TypeScript SDK, `jsonSchemaOutputFormat(schema)` sends the schema exactly as written.**
False. The helper transforms the schema by default. `jsonSchemaOutputFormat(schema, { transform: false })` sends it unchanged.

**2. `jsonSchemaOutputFormat()` has a default transformation of its own, different from the one in the Zod helper `zodOutputFormat()`.**
False. The default transformation is the same in both.

**3. Both TypeScript helpers catch a value below `minimum`.**
False. `minimum` is a constraint that the API doesn't support, and response validation belongs to `zodOutputFormat()` alone. With `jsonSchemaOutputFormat()`, the violation goes unnoticed.

**4. The Go SDK can transform a schema held in a map.**
True, on the beta API, by passing the map through `BetaJSONSchemaOutputFormat()`. A plain request puts the `map[string]any` in `anthropic.JSONOutputFormatParam`'s `Schema`, which sits in the `Format` of `anthropic.OutputConfigParam`, the `OutputConfig` of `anthropic.MessageNewParams`.

**5. These C# and Java lines react alike when the response has no text block.**

```csharp
if (response.Content.Select(block => block.Value).OfType<TextBlock>().FirstOrDefault() is { } textBlock)
{
    var result = JsonSerializer.Deserialize<JsonElement>(textBlock.Text);
}
```

```java
String json = client.messages().create(createParams).content().stream()
    .flatMap(contentBlock -> contentBlock.text().stream())
    .findFirst()
    .orElseThrow()
    .text();
```

False. The C# guard skips the body, so nothing is deserialized into a `JsonElement`. The Java chain throws at `orElseThrow()`. When a block exists, the Java string can be read as a Jackson `JsonNode`.

**6. A Java sample with nested schemas exists.**
True. `StructuredOutputsRawExample.java` in the `anthropics/anthropic-sdk-java` repository builds a nested schema with arrays and descriptions.